**Rollout checklist: letting members tag chats and sessions in Claude Enterprise**

Chat and session tags label work done outside claude.ai projects, in chats and in Claude Code and Cowork sessions. Once members apply them, a Usage and Cost Analytics API report counts that work by tag alongside projects. The reports are a beta for eligible Claude Enterprise organizations (beta header `analytics-usage-cost-2026-08-24`). An administrator can work through these items in order.

1. **Meet the shared prerequisites.** They are the same as for a report by project tag: access, a tag key and an Analytics API key. The tag key is the tag's name, such as `cost_code`, as distinct from a value such as `CC-4410`.
2. **Don't wait for projects to be tagged.** Tagged projects are optional for this report.
3. **Have an owner enable the tag for chats and sessions.** The owner opens the tags page in claude.ai (claude.ai/admin-settings/tags) and sets the tag's **Chats and sessions** setting to **Optional** or **Required**.
4. **Tell members they can start.** With that setting in place, a member can tag a chat or session that isn't in a project.
5. **Give the reporting team the grouping dimension.** Grouping by `tags.claude_apps[cost_code]` returns cost for each `cost_code` value across projects, chats and sessions. The part in brackets is your own tag key, so an organization whose key is `department` groups by `tags.claude_apps[department]`. The word `claude_apps` never changes.